**ZIP layout for a custom Claude skill**

A custom skill's ZIP file is the package you upload to Claude. A custom skill is a folder of instructions built around a `SKILL.md` file, and the archive must hold that folder itself at its top level:

```
my-skill.zip
└── my-skill/
    ├── SKILL.md
    └── scripts/
```

Check one thing before zipping: the directory name has to be the same as the `name` field in the frontmatter of `SKILL.md`. In this example, the folder is `my-skill/`, so the frontmatter says `name: my-skill`.